`AnthropicFoundryClient` is the client that the Anthropic C# SDK provides for using Claude on Microsoft Foundry. It is found in `Anthropic.Foundry`, a separate NuGet package. The client works with `DefaultAnthropicFoundryCredentials.FromEnv()` or with explicit credentials, so either form can supply its authentication. The package is added to a .NET project with this command:

```bash
dotnet add package Anthropic.Foundry
```